**Why a self-hosted runner's tokens work only through a proxy**

A Claude Code session on a self-hosted runner may hold a token that is usable only when requests pass through an Agent Proxy for the same environment, and the runner's own token may behave the same way. That is the result of registering through the self-hosted Agent Proxy, which a runner does by default as soon as it has the proxy's address. An administrator should not assume that all tokens are restricted like this, since a few remain usable without the proxy.